`toBuilder()` is the way to get a changed version of a request or response object in the Anthropic Java SDK, since those objects have no setters. It converts an instance back to a builder, and `build()` then returns a modified copy. An object that was already built isn't affected by changes to a builder, so in this Claude API example `params` still has a `maxTokens` of 1024.

```java
MessageCreateParams params = MessageCreateParams.builder()
    .maxTokens(1024L)
    .addUserMessage("Hello, Claude")
    .model(Model.CLAUDE_OPUS_5_6)
    .build();

MessageCreateParams modified = params.toBuilder()
    .maxTokens(2048L)
    .build();
```